**When a Claude for Manufacturing skill tells me a dashboard was "updated," what has actually happened?**

Under the plugin's `live-dashboard.md`, a skill may use that word only when the publish call returned a URL in that same run. Intending to publish does not qualify, attempting a publish does not qualify, and neither does an update made the day before. The stated reason is that a plant person who reads "updated" stops checking, so the word has to be true every time it is printed. The reporting line names both the dashboard and the URL:

> *Updated **Fairview: Operations Command Center** — `<url>`. Private to you until you share it.*